# What a Claude Code plugin is and where it comes from

A plugin is a package that extends Claude Code. When you install one, its skills, agents, hooks, and MCP servers are added to Claude Code on your machine. Plugins are distributed through marketplaces, which are catalogs of plugins, and you can use them in the terminal, the desktop app, an IDE, or a cloud session.

Install commands identify a plugin with two names joined by `@`: the plugin comes first and its marketplace second. In `commit-commands@claude-plugins-official`, the plugin is `commit-commands` and the marketplace is `claude-plugins-official`, which is Anthropic's official marketplace. That plugin is a useful first example because its purpose is narrow. It gives Claude Code commands for committing, pushing, and opening pull requests, and one of them is `/commit-commands:commit`.

The name after the `@` tells you whether any preparation is needed. Claude Code registers `claude-plugins-official` by itself the first time you start an interactive terminal session, so after that first session you can install its plugins without adding anything. Every other marketplace has to be added before you install from it. If a colleague sends you an install command that ends in something other than `@claude-plugins-official`, add that marketplace first and run the command afterward.

You can also find plugins on the web at claude.com/marketplace. A plugin's **Claude Code** button there copies an install command written for your shell, in this form:

```text
claude plugin install <name>@claude-plugins-official
```

This shell form starts with `claude plugin install`, while the command typed inside a running Claude Code session starts with `/plugin install`.